A business development manager at a consulting firm had a crowded week ahead. A target company was on her list and she did not know whether anyone in the firm had a contact there. Two existing clients had gone quiet, and she had a pitch meeting to prepare for.

According to Introhive's listing in the Claude marketplace, the Introhive MCP Server, which gives Claude access to a firm's collective relationship network, covers each of these tasks. Introhive says Claude can identify who knows a key prospect, which addresses her target company. It says Claude can pinpoint at-risk accounts, relevant to the quiet clients, and generate meeting briefs for her pitch. The listing also names surfacing cross-sell signals, signs that a current client might buy another service. Introhive describes all of this as happening within a team's everyday workflow.